The Claude Customer Support Agent is a quickstart project kept in the `customer-support-agent` directory of Anthropic's GitHub repository anthropics/claude-quickstarts. Its README describes it as "an advanced, fully customizable customer support chat interface." Claude powers the conversation, and Amazon Bedrock Knowledge Bases handle knowledge retrieval. Like the other Claude Quickstarts, it is meant as a foundation that developers can build upon and customize for their own needs.